Someone who no longer wants Claude to read any of their financial accounts has two places to act. One is my.plaid.com, Plaid's own site for your connections (Plaid is the network that connects Claude to banks), where Claude can be disconnected. The other is inside Personal Finance, the US-only beta for Claude Pro, Max and Ultra plans: open your linked accounts and unlink every bank. Doing so wipes the dashboard's widgets, budgets and other widget settings, and setup answers, and this can't be undone. The control that does it is "Unlink all banks."